A clinical operations lead at a device company needs a complete trial document for stakeholders, but she wants to read a draft before anything is finalized. Full Protocol mode of the clinical-trial-protocol-skill, in Anthropic's anthropics/life-sciences repository, includes that checkpoint. After she selects "Full Protocol" from the main menu, the skill guides her through Steps 0-5 sequentially. It does everything that Research Only mode does, which is collecting intervention information, researching similar trials, finding FDA guidance and pathways, and summarizing the research. It also generates all protocol sections. The workflow pauses after Step 4, the Protocol Operations step covering assessments, statistics and operations, so that she can review the draft protocol. The final protocol document is generated when she is ready.